**How much text the Claude Haiku 5.5 context window holds**

The context window of Claude Haiku 5.5 is 1M tokens. In everyday units, that comes to roughly 555k words, or about 2.5M Unicode characters, on the current tokenizer that debuted with Claude Opus 4.7. Claude models predating that tokenizer fit more text into the same token count, about 750k words per 1M tokens.